**`code_challenge_methods_supported` in authorization server metadata**

`code_challenge_methods_supported` is the metadata value that tells a Model Context Protocol (MCP) client that an authorization server supports PKCE, for example:

```json
"code_challenge_methods_supported": ["S256"]
```

An authorization server used for MCP must serve its metadata through RFC 8414 (OAuth 2.0 Authorization Server Metadata) or OpenID Connect Discovery, and that metadata must contain this value. Look at the real document before choosing a product. Some products support PKCE but leave the value out, and clients that follow the MCP specification then refuse to connect.